**Q: I'm building a recorder so users can demonstrate tasks for Claude. What should I store for each action?**

In Anthropic's data model for recorded demonstrations (the pattern behind "Teach Mode" in Claude in Chrome), the fundamental unit is a "workflow step", a single action captured during recording. Its example requires `action`, `description` and `timestamp`; every other field is optional.

```python
from dataclasses import dataclass, field
from typing import Literal, Optional

@dataclass
class WorkflowStep:
    action: Literal["click", "type", "navigate", "scroll", "select"]
    description: str                         # Human-readable, e.g. "Click the Submit button"
    timestamp: float
    selector: Optional[str] = None           # CSS selector or XPath
    coordinates: Optional[dict] = None       # {"x": int, "y": int}
    url: Optional[str] = None
    screenshot: Optional[str] = None         # Base64-encoded screenshot
    viewport_dimensions: Optional[dict] = None  # {"width": int, "height": int}
    speech_transcript: Optional[str] = None  # Voice narration, if captured
    value: Optional[str] = None              # For type actions
```